An IT administrator at a school is adapting an inbox-cleaning script and wants a trace to read whenever filing a message goes wrong. He works from the email-agent demo in Anthropic's claude-agent-sdk-demos repository, where event-driven TypeScript scripts are called listeners. The `auto_archive_newsletters` example, which runs on `email_received`, shows the pattern that he needs. Its three actions on a newsletter, `archiveEmail`, `markAsRead` and `notify`, all sit inside one try/catch block. If any of the awaited calls throws, the remaining ones are skipped and the catch branch logs the failure with `console.error("Failed to archive:", error)`. Here `email` is the incoming message and `context` is the `ListenerContext` passed to the handler.

```typescript
try {
  await context.archiveEmail(email.messageId);
  await context.markAsRead(email.messageId);
  await context.notify(`📦 Auto-archived newsletter: "${email.subject}"`, {
    priority: "low"
  });
} catch (error) {
  console.error("Failed to archive:", error);
}
```